The Claude Sonnet family has no single size for the tool use system prompt, the prompt that the Claude API adds automatically when `tools` is used. The size belongs to each model version. With `tool_choice` set to `auto` or `none` and at least one tool provided, the counts are:

- Claude Sonnet 4.6: 497 tokens
- Claude Sonnet 5: 354 tokens
- Claude Sonnet 5.5: 286 tokens
- Claude Sonnet 5.6: 285 tokens

A cost estimate therefore needs the exact version.